**Reading 403 and 421 from the HTTP Managed Agents MCP server**

HTTP 403 and HTTP 421 point to different request headers on the TypeScript MCP server for Claude Managed Agents in anthropics/claude-quickstarts. A 403 shows that the caller is a browser rather than an MCP client: server-to-server MCP clients send no `Origin`, and this request carried one missing from `ALLOWED_ORIGINS`. A 421 concerns the `Host` header. It clears once the tunnel or deploy hostname, including the port if the client sends one, has been added to `ALLOWED_HOSTS`.